`basicdocs-forms`, a component of the Basic Docs plugin on the Claude marketplace, fills out government forms from the chat and finds the form for a task. The listing names the W-9, the I-9, USCIS forms (I-130, N-400) and the U.S. passport application (DS-11). It also covers forms of Germany and other countries. The plugin as a whole is described as not legal advice, and it hands nothing in.